**Narrowing an allowed host by app part or by tool**

Claude Desktop on 3P (third-party deployments) can open a host to one part of the app or to web fetch only. Naming `claude` or `code` in `surfaces` picks the part, and omitting it covers both. Putting `WebFetch` in `tools` keeps commands away from the host, while omitting it lets them through.

```json
{"host": "*.corp.com", "surfaces": ["claude"], "tools": ["WebFetch"]}
```

Only `host` is mandatory. It accepts a single host, a subdomain-only wildcard, `$packageManagers` or `*`, and Code disregards a trailing `:port` on a host or wildcard. These objects are the entries of `allowedEgressHosts`.